Pagination cursors in the Claude Compliance API, the values a client stores to continue through paged results, are scoped to the organization and not to the key. A cursor saved before a key rotation therefore remains valid afterward. For example, a pipeline that stored a cursor while using an old Compliance Access Key can send that same cursor with the replacement key.